**In an 8D, D5 and D7 both look like "fix it" steps. What's the difference supposed to be?**

They work at different scopes. In the 8D (eight disciplines) report that the root-cause-capa skill of the Claude for Manufacturing plugin drafts, D5 holds the chosen corrective actions and D7 covers preventing recurrence. The skill's reference puts it in two short sentences: "D5 fixes this problem. D7 stops the class of problem."

A D5 action addresses the root cause recorded in D4 and names the link in the causal chain that it breaks. D7 is the system-level change that keeps the whole class of problem from returning. An entry that only resolves the nonconformance in front of you therefore does D5's job and leaves D7 unanswered.